A former school administrator testing an idea for a scheduling tool has just completed her fifth interview and wants a regular check on whether the idea is holding up. An exercise in Anthropic's Founder's Playbook sets the rhythm at every five customer interviews. At each of those points she directs Claude Cowork, the workspace the guide suggests for research and analysis built from files and systems, to synthesize her notes into two lists: the evidence that supports her hypothesis and the evidence that challenges it. Then she compares their lengths. If the supporting list is significantly longer than the challenging one, the guide has her ask Claude whether that asymmetry reflects what is actually in the data or what she was hoping to find.